When a webhook about its daily translation agent arrives, a subtitle studio's backend pages through the launch history and picks the entry closest to the current time. Occasionally it picks the wrong one.

The guesswork can go. In Claude Managed Agents (beta header `managed-agents-2026-04-01`), every trigger attempt of a deployment writes a deployment run record with a `drun_` ID. A `deployment_run.*` webhook event carries that ID as `data.deployment_run_id`, so the handler can fetch precisely that record. In Python, with `run_id` taken from the event:

```python
run = client.beta.deployment_runs.retrieve(run_id)
print(run.created_at, run.session_id or run.error.type)
```

Over raw HTTP the call is `GET /v1/deployment_runs/{deployment_run_id}`. These webhook events are delivered for scheduled runs only. Manual runs emit no `deployment_run.*` events, so the handler won't hear about them.